"What do we lock down, how do we swap secrets, and what happens if one leaks?" The sole operator of a theater's ticketing backend is drafting handover notes under those questions. The theater's seat-map MCP server is attached to Claude through MCP tunnels on Claude Platform (a research preview that requires an access request), installed on Kubernetes with the Anthropic Helm chart.

Anthropic's security guidance for MCP tunnels matches the notes, covering hardening, credential rotation and breach response: https://platform.claude.com/docs/en/agents-and-tools/mcp-tunnels/security.

One rotation procedure belongs in the notes already. With programmatic access, where the chart's setup component authenticates through Workload Identity Federation, increment `tunnel.tokenVersion` in `values.yaml` and run `helm upgrade` with `--version` and `--set setup.force=true`. Without it, clicking **Rotate token** in the Claude Console invalidates the current tunnel token immediately. A pod that restarts with the old token cannot reconnect until the `mcp-tunnel-token` Secret is updated and the rollout completes.